# Code review: a skills list for a Managed Agents agent

A pull request defines this list, to be passed as `skills` to `client.beta.agents.create` in the Anthropic Python SDK. The agent, built on Claude Managed Agents (beta), edits Excel workbooks using one team-authored skill. Skills are reusable file-based resources that give an agent domain expertise.

```python
skills = [
    {"type": "anthropic", "skill_id": "xlsx", "version": "latest"},
    {"type": "anthropic", "skill_id": "pptx"},
    {"type": "custom", "skill_id": "Workbook Rules"},
]
```

**Third entry: wrong identifier.** "Workbook Rules" is the skill's `display_name`, an optional label of up to 255 characters that falls back to the `name` in `SKILL.md` when unset. Several skills in one workspace can carry the same label. For `type` `custom`, the `skill_id` is the `skill_*` ID returned when the skill was created. Short names such as `xlsx` belong to entries whose `type` is `anthropic`.

**Second entry: not needed.** This agent never touches PowerPoint. Every added skill puts instructions and metadata into the session's context window, a modest cost, and more mounted skills mean a slower sandbox start. Remove `pptx`.

**First entry: fine.** Pre-built skills accept `version` just as custom ones do. Writing `latest` is redundant because omission gives the same result; a specific version would pin the skill.

The corrected list:

```python
skills = [
    {"type": "anthropic", "skill_id": "xlsx"},
    {"type": "custom", "skill_id": "skill_01AbCdEfGhIjKlMnOpQrStUv"},
]
```

Ports to other SDKs should note the spellings: `skill_id` becomes `skillId` in Java, `skillID` in PHP, and `SkillID` in C# and Go.